# Writing a Pre-Upload Lint Step for Custom Agent Skills

A continuous integration job can test a custom Agent Skill against the Claude Skills API requirements before anything is uploaded. A custom Skill is a folder led by a `SKILL.md` file with YAML frontmatter. The function below is plain local Python and receives the already parsed `name` and `description`.

```python
import re
from pathlib import Path

def lint(root: Path, name: str, description: str) -> list[str]:
    problems = []
    if not (root / "SKILL.md").is_file():
        problems.append("SKILL.md is missing from the top level")
    size = sum(p.stat().st_size for p in root.rglob("*") if p.is_file())
    if size >= 30_000_000:
        problems.append("bundle must be under 30 MB uncompressed")
    if not re.fullmatch(r"[a-z0-9-]{1,64}", name):
        problems.append("name has a bad length or characters")
    if "anthropic" in name or "claude" in name:
        problems.append("name uses a reserved word")
    if not description or len(description) > 1024:
        problems.append("description is empty or too long")
    if re.search(r"<[^>]+>", description):
        problems.append("description may contain an XML tag")
    return problems
```

Each check maps to a rule:

- **Location:** `SKILL.md` belongs at the upload root or at the top of a single enclosing folder.
- **Size:** the total must be below 30 MB uncompressed, so the job measures the folder and not an archive.
- **`name`:** at most 64 characters, only lowercase letters, numbers and hyphens, no XML tags, and no `anthropic` or `claude`. The character pattern already excludes angle brackets.
- **`description`:** non-empty, free of XML tags, and no longer than 1,024 characters.

After a clean run, the job either builds an archive with `zip -r financial_skill.zip financial_skill/` or sends individual file objects. The attached file name identifies each file: cURL uses the `;filename=` suffix, and the SDKs use file name arguments.